Fine-tuning takes a language model that has already been pretrained and trains it further on additional data. The model then begins to represent and mimic the patterns and characteristics of that dataset. It is useful for adapting a model to a specific domain, task, or writing style, but it calls for careful thought about the data and about possible effects on performance and biases. The Claude API does not currently offer it.